After a prompt rewrite, a news-summary service scores lower on its verbosity measure, which is the result the team wanted. Yet the eval report colours the drop as if the new prompt had made things worse.

The cause is a default in Claude's hillclimb eval report. Every `Metric` in the hillclimb/v2 `state.json`, the object describing one graded quality, has an optional `better` field that says which direction counts as improvement. It accepts `"higher"` or `"lower"`, it defaults to `"higher"`, and it drives how deltas (score differences between variants) are coloured. A measure where smaller is preferable needs `"lower"`.

```json
"metrics": [
  { "id": "accuracy", "kind": "binary" },
  { "id": "verbosity", "kind": "float", "better": "lower" }
]
```

`accuracy` keeps the default direction, and a fall in `verbosity` is now coloured as a gain.